**Q: We want our Claude plugin to go live on our own launch day. A colleague says that approval publishes it automatically, so we can't control the timing. Is he right?**

He's mistaken. Once a plugin is approved through the Claude directory submission portal, the developer decides when to publish it in Claude. Approval and publication are separate steps, and the second one is your call.

Anthropic described this as "Publish when you're ready" in its September 25, 2026 announcement of the portal, which developers use to submit plugins to the Claude directory. Your plugin still has to be approved first, and after that your team chooses the moment to publish.